**Q: Is it true the RevenueCat plugin for Claude Code can help debug purchase problems, including platform quirks?**

It is. The plugin includes a Troubleshooting agent that systematically diagnoses subscription and purchase issues. Its checks cover product configuration, entitlement wiring, webhook setup, and platform-specific gotchas, with iOS 18.x StoreKit bugs as one example.

You can engage the agent by describing the problem in ordinary language in Claude Code. The plugin's Claude marketplace listing suggests this prompt for debugging:

```
my users can't restore purchases on Android
```

Troubleshooting is one of three specialized agents in the RevenueCat plugin, next to Project Bootstrap for full project setup and Paywall Builder for styled paywalls.